Which figure belongs in the report after tuning a Claude-powered app against an eval? The one you calculate yourself from individual case results. A precomputed total may have been summed where it should have been averaged, or combined wrongly in some similar way, and the mistake is indistinguishable from a major win until a hand check exposes it. `/claude-api hillclimb` therefore has you bypass the manifest's aggregate field and recompute from the per-instance values in `results.jsonl`.